Workstations at a remote mining site share a thin, unreliable link to the internet. Gareth, the network administrator, runs a third-party (3P) deployment of Claude Desktop there and would rather not have each machine fetch model picker labels from outside.

Those requests are for the model catalog, the signed document of model names, descriptions, and thinking or effort options that the app fetches from `downloads.claude.ai` by default. Claude Desktop v2.110.0 (2026-09-15) gave 3P administrators two settings for it. Setting `modelCatalogEnabled` to `false` keeps the app's built-in labels and makes no catalog request. Setting `modelCatalogUrl` fetches the catalog and its signature file from a mirror inside your network instead. Gareth can host both files on a local server and point `modelCatalogUrl` at it; the document is still verified against the key built into the app.